The devextreme-datasource skill belongs to Dx Devextreme, a plugin made by DevExpress and listed in the Claude marketplace. It helps developers configure the DevExtreme data layer. The parts of that layer it names are DataSource, ArrayStore, LocalStore, ODataStore and CustomStore, and its help extends across Angular, React, Vue, jQuery and ASP.NET Core Controls.